How much room should a model get to reason about crop rotation? A farm planning startup asks this while evaluating Claude Sonnet 4.6 from OpenAI Python SDK code that caps output at 4,096 tokens.

Thinking is the feature to turn on. Through the OpenAI SDK compatibility layer, which connects an OpenAI client to the Claude API, any model other than Claude 5 and later and Claude Mythos Preview takes `thinking` set to `{"type": "enabled", "budget_tokens": N}`. The budget `N` has a floor of 1,024 and must stay below whichever of `max_tokens` or `max_completion_tokens` the request sets. With a cap of 4,096, a budget of 3,000 qualifies, while 500 is too small and 4,096 is too large.

```python
response = client.chat.completions.create(
    model="claude-sonnet-4-6",
    max_completion_tokens=4096,
    messages=[{"role": "user", "content": "What should follow beans in field 3?"}],
    extra_body={"thinking": {"type": "enabled", "budget_tokens": 3000}},
)
```

On Claude 5 and later and Claude Mythos Preview, omit the field.